**How the Python client decides whether and when to retry**

After a failed Claude API request, the Anthropic Python SDK settles two questions. The first is whether to try again. The status code normally decides that, but a response can override the status by carrying `true` or `false` in a header named `x-should-retry`. The second question is how long to pause between attempts. The SDK either follows the wait given in the `retry-after` header or falls back to a short exponential backoff.